**Reading a skill's details from a Claude API listing**

An identifier such as `skill_01JAbcdefghijklmnopqrstuvw`, two timestamps, a display name, a latest version ID, an origin and an object type all appear for each entry in the sample 200 response of `GET /v1/skills` (List Skills) in the Claude API. The identifier is in `id`, the timestamps are in `created_at` and `updated_at`, and the name and version ID are in `display_name` and `latest_version_id`. The origin is the object `source`, for example `{"type": "custom"}`, and `type` reads `"skill"`. These entries are Skill objects, found in the `data` array.